**An old project of mine uses `bash_20241022` with a computer-use header. I assumed I could swap in a current Claude model and keep the rest. Will that work?**

No. `bash_20241022` is the earlier version of the Claude API's bash tool, through which Claude asks your application to run shell commands. It works with exactly one model: the October 2024 Claude Sonnet 3.5, which has been retired. That version also carries two extra requirements. Requests must include the `anthropic-beta: computer-use-2024-10-22` header, and the SDK offers it only under its beta namespace.

Change the tool definition to the current version:

```json
{"type": "bash_20250124", "name": "bash"}
```

`bash_20250124` needs no beta header, and every current Claude model accepts it.